The operations director of a ski resort receives a cost report on the lift-status assistant and flips around looking for basics: what was examined, how quality was judged, and what a task cost beforehand.

A `/claude-api cost-optimize` report puts those three items at the top:

1. **Scope**: which Claude API call sites are covered, their traffic classes (distinct workloads), and the target platform.
2. **Quality bar**: the eval, test suite or outcome checks for the LLM calls, or a prominent statement that none exists.
3. **Baseline cost per task**: the starting figure.

They are established before anything else, taken from the request and the repository where those provide the answer, and from the developer where they don't. An early version need not have the dollar figure yet: the baseline value may read "pending Step 1" at first, Step 1 being the workflow's next stage.